**A token Claude uses once and doesn't keep**

Connector builders supporting Claude's auto-connect feature will issue one token that Claude spends on a single request and never saves. That request registers the customer's trusted issuer at the connector's setup endpoint, after an administrator approves the consent screen. The single-use credential is the access token for the `ema_issuer:manage` scope, issued in the express admin setup flow of Enterprise Managed Auth, which is available on Claude Team and Enterprise plans.